**`items.paused_reason` in `anthropic_beta_deployments`**

`items.paused_reason` is an attribute of each deployment returned by the `anthropic_beta_deployments` data source in the Anthropic Terraform provider, which is in public beta. It says why the deployment is `paused`. The value is non-null exactly when the deployment's `status` is `paused`, and it is null otherwise. Its nested schema has two read-only attributes, `error` and `manual`.

```
items.paused_reason
  error
  manual
```